**Q: Can I add a remote MCP server as a claude.ai connector without leaving my terminal? Also, `/mcp disable` on its own now just opens a screen. Is that a bug?**

Yes to the first, and no, it isn't a bug. Claude Code 2.1.335 (December 3, 2026) added `claude mcp add --web`, which adds a remote MCP (Model Context Protocol) server as a claude.ai connector from your terminal. It was released for paid plans.

That release also changed how `/mcp enable` and `/mcp disable` behave in the terminal when you give no server name: they open the MCP screen. To change every server at once, type `all`:

```
/mcp enable all
/mcp disable all
```

Run `claude --version` to confirm that you have 2.1.335 or later.